`Anthropic\RequestOptions`, with the client's options and the call's options merged, is what the Anthropic PHP SDK passes in third position to each middleware (code run around HTTP requests). Declare an optional parameter to read an option such as `fallbackState`, and treat the object as read-only.

```php
use Anthropic\RequestOptions;

$middleware = function (
    RequestInterface $request,
    \Closure $next,
    ?RequestOptions $options = null
): ResponseInterface {
    // read from $options, do not modify it
    return $next($request);
};
```

The SDK fills this position on every call, so a callable using its third parameter for another purpose has to be rewritten.